A product manager at an automation startup asks whether a better model can make existing assistants finish longer jobs, or whether her team would first have to rebuild something.

Dust's experience offers one data point. Dust is a platform for building AI agents that act in company systems through tool calls, such as updating a CRM record or querying a database. With Claude, Dust saw autonomous tool-calling depth, the number of such steps an agent takes in one run, rise from 4–5 to 8 or more. No engineering changes were needed for that increase. The result is Dust's, reported in Anthropic's customer case study, which does not specify which Claude versions produced the earlier and later figures.